**I'm new to this. If the Agentforce ADLC plugin designs my agent's personality, does it have to go into an .agent file?**

No, there are two possible destinations. The `agentforce-persona-generate` skill in the Agentforce ADLC plugin, listed in the Claude marketplace, encodes a persona either into Agent Script, meaning `.agent` files, or into Agentforce Builder field values. The persona it designs covers five things: identity, voice, tone, behavioral style and guardrails. Guardrails are part of that persona design alongside the voice and tone choices. The skill does its work by running four sequenced phases.